Recipients of a risk detection alert can click through to the console only if the self-hosted Claude Managed Agents server knows the address where people open that console. Filling in the three required email settings (`mail.host`, `mail.from` and `mail.recipients`) doesn't provide it, and there is no default, so the alerts have no link until you add the address. The setting for it is `console.url`, with the environment variable `CMA_CONSOLE__URL`.